A thin list of names run for conflicts is fine, but answering "no" is not: the record should show the counterparty, known affiliates, adverse counsel if known and key witnesses that were checked. Alongside that list go the clearing person, team or firm, a YYYY-MM-DD cleared date, notes on items flagged but cleared, a status (`cleared | pending | not-run | waived`) and the method declared in the practice profile `CLAUDE.md` (`corporate-legal | outside-counsel | system-check | informal | other`). These fields make up the conflicts check of the `/matter-intake` skill in Anthropic's claude-for-legal litigation-legal plugin.